Build with WordPress, a plugin from the Claude plugin marketplace, includes a site auditor that checks three things: accessibility, design and performance. The plugin's listing says the auditor does more than report problems. In the listing's words, "It fixes what it finds, then re-checks until everything passes." A suggested prompt in this area is "Check my site for accessibility and performance issues."